**Why would I include prompts where my Agent Skill is supposed to do nothing? Seems like wasted test slots.**

Staying inactive for unrelated queries is half of triggering accuracy, so those prompts test something real. The suite that an author submits with each Skill should contain 3–5 representative queries spanning three kinds of case: the Skill should trigger, the Skill should not trigger, and ambiguous edge cases.

For a Skill named `updating-crm-records`, that could look like this:

- Should trigger: "Change this account's owner in the CRM."
- Should not trigger: "Draft an agenda for Monday's meeting."
- Ambiguous: "This customer's details look out of date."

A suite of only positive cases can't reveal a Skill that activates when it shouldn't.